Changing models in Claude Code after leaving fast mode takes a separate step, the `/model` command. Switching fast mode off with a second `/fast` ends the higher-speed, higher-cost configuration, but the session keeps whichever model it was using at that point. A user who was on Opus 5.5 in fast mode therefore continues on Opus 5.5 at standard speed until they select another model.